After a reorganization at a publishing house, Elena has two chores in her Claude Enterprise organization. The "Print" team needs a new name and three more people, and twelve editorial teams all need a settings change she would rather not repeat twelve times.

For the first chore, she opens Organization settings > Groups and clicks the Print group in the list, which opens its edit form. There she can change the group name and display name, update custom role assignments, change visibility settings, and add or remove members. Groups synced from an identity provider via SCIM are an exception: they can't be renamed in Claude, and their members are managed in the identity provider.

For the second, she ticks the checkboxes beside the twelve groups. An "Edit settings" button appears, and clicking it lets her change settings for all selected groups at once.